**Q: Does my Claude support bot need to attach a link to every reply? And how strictly should it stay on subject?**

A link on every reply isn't the goal. The metric is citation provision relevance, which tracks how often links or sources are offered and how relevant they are. Target relevant sources in 80 percent of the interactions where additional information could benefit the customer, so the percentage is taken over those interactions only.

Staying on subject is measured as topic adherence. Aim for 95 percent of Claude's responses to relate directly to the support topic or to the customer's specific query. For a car insurance agent, a response counts when it is directly about car insurance or about what that customer asked.